**Fourthwall in the Claude marketplace: an overview**

Fourthwall is one of the plugins offered in the Claude marketplace, where its listing carries the tagline "Make custom merch & streetwear". A plugin here is an addition that a user adds to Claude, and this one brings Fourthwall's product creation into the conversation, so that custom apparel, merch and streetwear can be made directly inside Claude.

The starting material is a logo or an image. According to the listing, the plugin converts that artwork into physical goods, and the examples it names are t-shirts, hoodies, hats, mugs, stickers and plushies. The range is left open beyond those six, extending in the listing's words to "whatever swag / apparel you can dream up."

Design happens in text. A user types ideas into the chat and receives live previews that show the product in different colors and with the design in different placements. When the result is satisfactory, the user can place an order, and the listing states that no minimum quantity is required.

The work that follows an order falls to Fourthwall, by its own account. The listing names five responsibilities that it calls "the hard parts": manufacturing, fulfillment, shipping, customer support and sales tax. It also makes three claims about cost and stock, namely that there are no upfront costs, no inventory and no monthly fees. These are Fourthwall's statements about its service as presented in the Claude marketplace.